After a two-week holiday, Farida suspects that some of her stationery products are no longer live on Amazon. She has a few hundred items and no wish to open each one to see which have gone quiet.

One command in the Amazon Selling Partner plugin covers both the search and the repair:

```
/sp-fix-listing
```

Amazon Selling Partner is a beta plugin on the Claude marketplace that connects an Amazon Seller Central account to Claude. Its listing describes the command this way: "Find your suppressed/inactive listings and fix them (with your approval)".

Farida therefore doesn't need to know in advance which products are affected, because `/sp-fix-listing` finds the suppressed and inactive ones for her. The fixes depend on her approval, which matches the plugin's general statement that sellers review and approve every action without switching back to Seller Central.